# Decision guide: matching a need to a Claude Code feature (2.1.49 to 2.1.63)

Each entry pairs a situation with the feature that Anthropic's Claude Code added for it, along with the version.

**You want a session in an isolated git worktree.** Start Claude with `--worktree` or `-w` (2.1.49). For a subagent in a temporary worktree, use `isolation: "worktree"` (2.1.49). To declare isolation in an agent definition, write `isolation: worktree` (2.1.50). Version 2.1.63 made project configs and auto memory shared across worktrees of one repository.

**Your version control needs its own setup and teardown.** Use the `WorktreeCreate` and `WorktreeRemove` hook events (2.1.50), which apply when agent worktree isolation creates or removes worktrees.

**An agent should always run as a background task.** Set `background: true` in its definition (2.1.49). To kill background agents, press Ctrl+F, which asks for a second press as confirmation (2.1.49).

**You need to react when configuration files change mid-session.** The `ConfigChange` hook event (2.1.49) fires at that moment and allows enterprise security auditing and optional blocking of settings changes.

**The localhost redirect fails during MCP OAuth authentication.** Paste the callback URL by hand to complete authentication (2.1.63).

**You don't want claude.ai MCP servers made available.** Set `ENABLE_CLAUDEAI_MCP_SERVERS=false` (2.1.63).

**You want to serve your local environment.** Run `claude remote-control`, a subcommand added for external builds in 2.1.51 that enabled local environment serving for all users. Version 2.1.58 expanded Remote Control to more users.

**Your plugin should bring default configuration.** Ship a `settings.json` with it (2.1.49).